**How do I get Sonnet 5.5's step-by-step summaries on Claude Opus 5.6?**

*With `between_tools` we had a summary at each step of a tool run. I assumed that mode carries over to newer models.*

It doesn't carry over to Claude Opus 5.6. On Claude Sonnet 5.5, `thinking: {"type": "between_tools"}` turns off up-front thinking and returns a summary in each progress update. Claude Opus 5.6 answers that type with a 400 error.

There, thinking is adaptive, and progress updates (text between tool calls longer than a sentence or two) sit in `thinking` blocks that are empty by default. Set the type to `"adaptive"` and add `display`. The value `"updates"` summarizes progress updates while hiding reasoning; it's in beta and needs the `thinking-display-updates-2026-08-18` header. The value `"summarized"` returns progress and reasoning summaries mixed together.